On his first week at a catering-logistics startup, a junior developer gets two tickets: let the kitchen manager sign off on the agent's supplier orders, and let her halt the agent mid-task. He wants working code to model both on.

Claude Managed Agents (beta, TypeScript SDK) has a reference example for each. `tool-permissions.ts` covers the `user.tool_confirmation` round-trip, in which a tool-use event arrives with `evaluated_permission === 'ask'` and the client replies `'allow'` or `'deny'` using that event's `event.id`.

For the halt ticket, `interrupt.ts` is the match. It sends `user.interrupt` the moment it sees `span.model_request_start` on the stream, drains the stream until the session is idle, and finally verifies through `sessions.retrieve()`. The draining step matters because an interrupted session keeps running until it reaches a safe boundary. His version would swap the trigger for the manager's button and keep the remaining steps.